A plugin skill that stops loading on an SSH host after a Claude Desktop update may be absent from the plugin's marketplace entry, even though it exists in the plugin's repository. The remedy is to install a plugin whose entry includes that skill. The cause was v19.56994.1, released 2026-12-22, which made SSH sessions match local sessions in the plugin skills that they load.